Letter case matters when a tool is identified in a URL-source list for a Claude Managed Agents agent: "Web_Search" is not the same as "web_search", because the comparison is exact. This rule applies in the Anthropic Terraform provider's `anthropic_beta_agent` resource, to the lists that include or exclude tool results as sources of fetchable URLs, `server_tool_results.only.tools` and `server_tool_results.except.tools` under `web_fetch.url_sources`. Every entry in either list must set the string attribute that carries this value, `name`.

```terraform
server_tool_results = {
  except = { tools = [{ name = "web_search" }] }
}
```